**Environment worker as a host for custom tools**

In Claude Managed Agents (beta), the environment worker is able to serve custom tools, the user-defined tools that Claude requests but doesn't run itself, from the sandbox. This applies to sessions that run in a self-hosted sandbox. Among the tools it serves can be ones that wrap an MCP server located inside your network.